**Q: So my Zoom bot gets into the meeting just fine, but the permission check before raw recording comes back with an error. Where should I look first?**

Look at the Admin settings and see whether the Raw Data entitlement is enabled. That is the hint in the sample code of the Meeting SDK Bot (Linux) guide, from the partner-built Zoom plugin in the anthropics/knowledge-work-plugins repository. The permission check is the Zoom Meeting SDK call `CanStartRawRecording()` on the recording controller (`recordCtrl`). When it does not return `SDKERR_SUCCESS`, the sample logs the error code, prints the entitlement suggestion and returns without starting raw recording:

```cpp
SDKError canRecord = recordCtrl->CanStartRawRecording();
if (canRecord != SDKERR_SUCCESS) {
    cerr << "[BOT] Cannot start raw recording: " << canRecord << endl;
    cerr << "[BOT] Check: Raw Data entitlement enabled in Admin settings?" << endl;
    return;
}
```